**Preparing a machine to add a credentialed plugin catalog over SSH**

Before Claude Code can clone a private marketplace, a plugin catalog kept in a repository that needs credentials, over SSH, nothing in the connection may need interactive input. Make sure the key authenticates with no passphrase prompt and that the server is already listed in `known_hosts`. People who route git through a particular SSH program keep that arrangement, since Claude Code runs the program their git setup names. It can be named in git config's `core.sshCommand`, in `GIT_SSH`, or in `GIT_SSH_COMMAND`.